"AI hallucination", stated generically, is not accepted as a risk entry, because every listed risk has to be tied to the design being assessed. Each one is scored L, M or H for likelihood and for impact, matched to a specific control, marked Done, Planned or Gap, and assigned to an owner. After the list comes an assessment of the residual risk left once mitigations are counted. This is the Risks and mitigations table, Section 8 of the default AI impact assessment template in aia-generation, a skill from the ai-governance-legal plugin in anthropics/claude-for-legal.